**Handover memo: settings for the overnight data agent (Claude API, C# SDK)**

You are inheriting an agent that runs long tool loops with adaptive thinking, where Claude decides per request whether to reason. Four constraints shape its configuration.

First, the agent has no token budget for thinking, and adding one breaks it. Adaptive thinking is steered through effort. A `budget_tokens` value draws a 400 `invalid_request_error` reading `thinking.adaptive.budget_tokens: Extra inputs are not permitted`. Delete the budget and adjust effort.

Second, the model can't be swapped freely. Point the agent at a model that offers only extended thinking and the reply is the 400 `adaptive thinking is not supported on this model`. Extended thinking is deprecated, so treat it as a stopgap on such a model and move to one with adaptive thinking.

Third, the dashboard relies on progress updates, the notes that some models write between tool calls. They require `display` set to `"updates"` in `thinking` plus the `thinking-display-updates-2026-08-18` beta. Should the beta fall out of the request, or the value be mistyped into something unknown, you will see the 400 `thinking.{type}.display: Input should be 'summarized', 'omitted'`.

Fourth, the agent combines async tool calls with compaction at a token threshold. Any call that was in flight when compaction happened stays in `Messages` (the C# and Go name for `messages`) without changes, and so does its most recent result. Deliver further results as new blocks. Rewriting or removing that call afterward is one way to get the error that includes `The block is bound to a different conversation`.